Claude Opus 4.8, Opus 4.7, Opus 4.6, Opus 4.5, and Sonnet 4.6 are the Claude 4.x models that support programmatic tool calling, in which the model calls your tools from code inside a code execution container. All five are available for it in the Messages API on the Claude API, Claude Platform on AWS, Claude Models on Google Cloud (Anthropic managed), and Microsoft Foundry (hosted on Anthropic). Requests need the code execution tool at version `code_execution_20260120` or later.